**I have to tell leadership about a risk and I tend to ramble. Is there a step-by-step way to phrase it in Anthropic's product-management plugin?**

There is. Its stakeholder-update skill gives five steps, each with a sentence pattern:

1. State the risk clearly, with its cause: "There is a risk that [thing] happens because [reason]".
2. Quantify the impact: "If this happens, the consequence is [impact]".
3. State the likelihood and back it up: "This is [likely/possible/unlikely] because [evidence]".
4. Present the mitigation: "We are managing this by [actions]".
5. Make the ask: "We need [specific help] to further reduce this risk".

The sequence ends on a request for specific help.